**Q: My planning agent called Write three times. I assumed the Cookbook helper merges them all, or at least takes the last one. Which is it?**

Neither: it takes the first one that qualifies. `extract_plan_from_write_tool`, a Python helper in the Claude Cookbook chief of staff notebook (September 2025) for Claude Agent SDK plan mode, loops over the content strings captured from Write tool calls. It returns as soon as one has a valid `<plan>` block or is longer than `min_fallback_length` (default 500 characters).

```python
for content in write_contents:
    plan = extract_plan_from_xml(content)
    if plan:
        return plan, "Write tool capture"
    if content and len(content.strip()) > min_fallback_length:
        return content.strip(), "Write tool capture (no XML tags)"
return None, None
```

Both checks run on each string before the loop advances, so an early, long, untagged write wins over a later tagged one.